The starter code for a catering platform's prompt filter ends with a fallback that rejects anything no rule matched. The developer meant to revisit it and can't remember whether he did. Going live with that fallback would lock staff out of Claude.

**Test connection** in the Inference hooks endpoint dialog box exposes this before enforcement starts. Inference hooks let a Claude Enterprise organization's AI security server return allow or deny verdicts. The test sends a synthetic prompt to the URL and headers currently in the form, not the saved ones, so stored header values must be re-entered first. A successful result states which verdict came back, and a deny surfaces a deny-everything default.

The test has limits. It sends no file frame, the request type used by the beta file checks. A verdict therefore doesn't show that the server inspects file frames or accepts large request bodies.